**`OfContainer` versus `OfContainers` in the Claude Go SDK**

`OfContainer` is the name of the container field on beta unions in the latest version of the Claude Go SDK. Older v2 versions call the same field `OfContainers`. No constructor in v2 is named after it, so the rename concerns the field only. One type is outside the change: `MessageCreateParamsContainerUnion` goes on using `OfContainers` in the latest version as well.